Asked to check whether a rewritten prompt improved workout-plan generation, a developer at a fitness startup sketches something bigger: one test suite and one overall score covering all six Claude-powered features, from meal ideas and progress recaps to the workout plans themselves.

The scope should shrink to the request. An eval is a set of input examples, a way to run the app on each input, and a way to grade each output. For a Claude-powered application the rule is one flow, one eval, where a flow is a single feature path such as generating a workout plan. An app with six flows needs six separate evals, and a grand unified eval is a failure mode to avoid.

The developer builds the workout-plan eval with its own inputs, runner and grader, then stops. The other five flows would each be a separate eval.